About 750k words fit in 1M tokens on older Claude models, but that estimate is too high for newer ones such as Claude Opus 5.6. A million tokens now holds approximately 555k words, which is around 2.5M Unicode characters. The dividing line between the two estimates is Claude Opus 4.7, the model that brought in the current tokenizer.